Before naming a backup model for declined Claude Platform requests, a developer needs two pieces of information. The developer has to know whether that model is one that can take over a refused request, and also which parts of the request should be altered once it does. Anthropic answers both in one place, the reference called "Fallback models," which belongs to its material on refusals and fallback.